The `RULEBOOK.md` template in the Claude Code Migration Kit, a starter kit for language migrations with Claude Code, asks its user to define how input paths map to output paths. The line to fill in reads:

```
Source `[path pattern]` → target `[path pattern]`.
```

The mapping follows the rule "One source file, one target file," and no exception is permitted unless a rule in the rulebook allows it. Two more placeholders sit beneath it: one for a module/package naming rule and one for a test file naming rule.